**Recognizing an approved EFS customer in the response**

An approved Enterprise Frontier Safeguards (EFS) customer on Claude Platform can be recognized by an overall `active` status, accompanied by four named features that each report a status. In the JSON below, all four features are `active` as well:

```json
{
  "status": "active",
  "features": {
    "data_retention_exemption": { "status": "active" },
    "cmek": { "status": "active" },
    "storage": { "status": "active" },
    "human_review_exemption": { "status": "active" }
  }
}
```

This object is the value of `programs.efs`, returned when a platform that offers EFS retrieves the customer's user profile with `GET /v1/user_profiles/{id}`.